**Displaying an MCP tool that has no `title`**

Most objects in the Model Context Protocol (MCP) 2026-07-28 schema, such as resources and prompt arguments, fall back to `name` for display if their optional `title` is missing. Tools have one extra step. Before settling on `name`, a client showing a `Tool` without a `title` should look inside the tool's annotations and prefer a title found there. Only if that value is also absent should `name` be the display text. The field to check is `annotations.title`.